New versions of the eligibility list for Enterprise Frontier Safeguards (EFS) matter for customers that a platform hasn't marked yet. The platform checks whether a newer version exists and applies it to those unmarked customers. A new version doesn't undo earlier eligibility: a customer who was eligible when the platform first served them with EFS remains eligible after coming off the list. The one exception is when Anthropic tells the platform otherwise.